**Why a session with a non-github.com repository fails to start**

A session in a Claude Code self-hosted environment (public beta for Team and Enterprise plans) can fail to start because one of its repositories lives somewhere other than github.com, for example on GitHub Enterprise Server. One such repository is enough, even when the rest are on github.com. This happens on runners that ask Anthropic to handle git for their sessions, since Anthropic agrees only when all of a session's repositories are hosted on github.com. The feature behind the restriction is the Anthropic git proxy, which has no GitHub Enterprise Server support yet.